# How to read a telemetry destination's full workspace list with curl

The Claude API returns a telemetry destination's workspace list in pages. These steps collect all of it through the List Telemetry Destination Workspaces endpoint.

**1. Request the first page.** Set `DESTINATION_ID` to the destination's ID and send the request without a `page` parameter:

```bash
curl https://api.anthropic.com/v1/organizations/telemetry_destinations/$DESTINATION_ID/workspaces \
    -H 'anthropic-version: 2026-10-21' \
    -H "Authorization: Bearer $ANTHROPIC_API_KEY"
```

The API key travels as a bearer token in the `Authorization` header. The `anthropic-version` header is optional for this endpoint.

**2. Choose a page size.** With no `limit` in the query, a page holds up to 20 entries. Any value from 1 to 1,000 is allowed, so a long list needs fewer requests with a larger `limit`.

**3. Read the two response fields.** `data` is the array of `TelemetryDestinationWorkspace` entries for the current page, ordered newest first. `next_page` is either a string cursor or null.

**4. Follow the cursor.** When `next_page` is a string, pass it back as the `page` query parameter. The cursor is opaque, which means it is sent exactly as received and is never parsed or built by hand. Here `NEXT_PAGE` holds the value from the previous response:

```bash
curl -G https://api.anthropic.com/v1/organizations/telemetry_destinations/$DESTINATION_ID/workspaces \
    --data-urlencode "limit=1000" \
    --data-urlencode "page=$NEXT_PAGE" \
    -H 'anthropic-version: 2026-10-21' \
    -H "Authorization: Bearer $ANTHROPIC_API_KEY"
```

**5. Stop at null.** Repeat step 4 until a response arrives with `next_page` set to null, which marks the last page.